A developer looking for where to choose the model, system prompt and tools in Claude Managed Agents finds them on the agent, as the fields `model`, `system` and `tools`. Since a session can only start from an existing agent, that object must come first. In Python it is made with the beta call `client.beta.agents.create()`, and its ID is then handed to the session.

```python
# agent was returned earlier by client.beta.agents.create(),
# environment by client.beta.environments.create()
session = client.beta.sessions.create(
    agent=agent.id,
    environment_id=environment.id,
    async_tools={"type": "enabled"},
)
```